**A conversation about what "not supported" covers on Amazon Bedrock**

A new engineer had been asked to plan an agent that calls Claude on Amazon Bedrock, and she brought her questions to a colleague.

"I heard the MCP connector doesn't exist on Bedrock," she said.

He asked which endpoint she meant. On `bedrock-mantle`, where Claude in Amazon Bedrock serves the Messages API, the MCP connector is indeed unavailable, and so are the other pieces of agent infrastructure, Agent Skills and programmatic tool calling. The server-side tools are missing there too: code execution, web search, web fetch and advisor.

"Then agents are off the table?"

They are not, he said, because Claude Managed Agents is available on Amazon Bedrock. It has its own endpoint, its own client and setup, and its own permission policy defaults. He warned her against carrying the `bedrock-mantle` gaps over to it, since Managed Agents keeps a separate account of what is unavailable, and that account is the one to read.

She turned to reliability and asked whether she could set the `fallbacks` parameter on her Messages API requests. That parameter drives server-side fallback, he explained, and `bedrock-mantle` doesn't offer it. Her application would need the client-side fallback pattern in its place.

"How do I check the next feature without asking you?"

He told her to locate it in the Features overview, open its page and read the part headed Availability. The name to look for there is Amazon Bedrock, which is what those pages call the `bedrock-mantle` endpoint.